**PR Steward: protecting other branches**

PR Steward pushes Claude's commits to GitHub pull requests, and its setup begins with an approval rule on the repository's default branch. Other branches are handled separately. Add GitHub branch rules to any other branch that should be protected from PR Steward's pushes, and block force pushes on the branches whose history should be kept. These rules are added before PR Steward is turned on.